Questions about things that happened or changed after Claude's knowledge cutoff need a live view of the web. Claude Platform supplies that view as a tool that fetches current web content for Claude and returns an answer with citations for the sources it drew from the results. A developer who wants both fresh information and a trail back to where it came from should use the web search tool, which is named `web_search` in Messages API requests.